**Q: For HD in the Zoom Video SDK for Web, I assume I can pass `{ hd: true }` to `startVideo` for everyone and skip any checks. Fine?**

Not according to the video-sdk/web skill in the Zoom plugin, part of Anthropic's knowledge-work-plugins repository, which says to check HD capability before enabling it. The media stream has a method for this, `isSupportHDVideo()`, which reports whether 720p is supported. The skill's pattern starts video with the HD option only when that check passes. The stream itself comes from `client.getMediaStream()`, called after the session has been joined.

```javascript
const stream = client.getMediaStream();

// Check if 720p is supported
const hdSupported = stream.isSupportHDVideo();

if (hdSupported) {
  await stream.startVideo({ hd: true });
}
```